# How automatic retries work in Claude Tag

Claude Tag lets people work with Claude in Slack channels and DMs by mentioning `@Claude`. The work in a conversation runs in a session, and that session depends on an API that can fail partway through a task. When the API returns repeated errors, Claude posts this in the thread:

> I hit repeated API server errors. I'll retry automatically in about 2 minutes — no need to do anything. Mention me to retry sooner.

No work is lost at this point. Waiting is enough, and mentioning Claude in the same thread brings the retry forward.

Three rules govern the automatic retry:

- The same conversation wakes again by itself, at most three times.
- Each retry names a longer wait than the one before.
- A newer message from you in the thread cancels the retry that was pending.

Two related messages follow the same pattern: the one that starts "Claude is over capacity right now" and the one that starts "I hit API rate limits". Both retry automatically, and both respond to a mention with an earlier retry.

The promise of a retry isn't always present. Once the retries are used up, or when the session isn't a thread session, the server error message ends "and stopped after retrying. Mention me to continue." Claude then needs a mention in the same thread before it resumes.

Two other messages never offer an automatic retry and always ask for a mention:

- "The API request timed out and I stopped after retrying. Mention me to continue."
- "An API server error cut my last response short, so it may be incomplete. Mention me to continue."